Plugin attribution exists on just three Claude surfaces: Cowork, Claude Code, and Chat and Cowork unified (Cowork's features inside claude.ai chat). As a result, the `product` dimension on the organization analytics `/plugins` endpoint takes only the values `cowork`, `claude_code` and `chat_cowork_unified`. The other two product names used in organization analytics, `chat` and `office_agent`, do not occur in `/plugins` results.